**Inference provider (self-hosted Claude Managed Agents)**

The inference provider is the service that receives model calls from a self-hosted Claude Managed Agents server. The Claude API fills that role by default. Four alternatives can replace it: Amazon Bedrock, Claude Models on Google Cloud (Google managed), Microsoft Foundry, and a model gateway that you run yourself. To get self-hosted Claude Managed Agents in the first place, request access through your Anthropic account team.